**Keeping Claude Code out of `migrations/`**

When nothing under `migrations/` may be changed, two pieces of Claude Code configuration work together. The first is a `PreToolUse` hook, which fires ahead of a tool call and exits with code 2 when the path falls in that folder. Ask Claude to `write a hook that blocks edits to the migrations folder` and confirm it with `/hooks`. The second is a deny rule that extends the block to edits by some shell commands (some, not all), set in `.claude/settings.json`:

```json
{
  "permissions": {
    "deny": ["Edit(./migrations/**)"]
  }
}
```